# Code review: a tool and a hook for the Claude Agent SDK (Python)

The submitted code, which does not yet match the SDK's shapes:

```python
@tool("lookup", "lookup", {"city": str})
def lookup(city):
    return "sunny"

def log_prompt(text):
    print(text)

options = ClaudeAgentOptions(hooks={"UserPromptSubmit": log_prompt})
```

**Comment 1, tool description.** The arguments of `@tool` are name, description and schema. The model sees the name, and the description guides its decision, so the description should say when the tool applies. The schema is fine as written, because Python types are auto-converted.

**Comment 2, tool body.** A tool is an async function that takes one `args` dict and returns a dict with a `content` list, not a bare string.

**Comment 3, hook signature.** A hook is also async, takes `input_data`, `tool_use_id` and `context`, and returns `HookJSONOutput`. Import the types from `claude_agent_sdk.types`.

**Comment 4, registration.** Wrap the hook in a `HookMatcher`, then place the matcher in a list under the event name.

**Comment 5, design.** Keeping the logging in a hook is right. The model calls tools mid-turn and knows about them, while the SDK calls hooks on lifecycle events and keeps them invisible to the model.

The revised code:

```python
from claude_agent_sdk import tool, HookMatcher, ClaudeAgentOptions
from claude_agent_sdk.types import HookContext, HookInput, HookJSONOutput

@tool("lookup", "Use when asked about a city's weather.", {"city": str})
async def lookup(args: dict) -> dict:
    city = args.get("city", "")
    return {"content": [{"type": "text", "text": f"{city}: sunny"}]}

async def log_prompt(
    input_data: HookInput, tool_use_id: str | None, context: HookContext
) -> HookJSONOutput:
    print(input_data)
    return {
        "hookSpecificOutput": {
            "hookEventName": "UserPromptSubmit",
            "additionalContext": "Weather questions are supported.",
        }
    }

matcher = HookMatcher(matcher=None, hooks=[log_prompt])
options = ClaudeAgentOptions(hooks={"UserPromptSubmit": [matcher]})
```